A Claude Code login that fails for no clear reason is, in most cases, resolved by authenticating again from a clean state. That means ending the current sign-in entirely, closing Claude Code, and then launching `claude` to go through authentication from the start. The command that performs the complete sign-out, run before you close the program, is `/logout`.